**Should my client wait for an automatic retry if a web tool fails to initialize on an agent I defined a while back?**

Don't wait, because no retry comes. In Claude Managed Agents (beta, header `managed-agents-2026-04-01`), the API validates `web_search` and `web_fetch` settings when you create or update an agent, or a session that supplies `tools`. The session then checks the configuration again when it first initializes the tool. A setting that was accepted earlier may no longer be valid at that point, and in that case the session emits a `session.error` event and returns to `idle` without retrying. Have your client listen for `session.error`, correct the setting on the session's tools and on the agent, and send a new `user.message`.